# Planning for tool runners or manual resumes in Go

If a server-held conversation will be driven by a tool runner, or might need an early-stopped turn resumed by hand, per-call credentials and per-call MCP servers are the wrong placement. Put both on the thread at the moment it is built. In the Anthropic Go SDK, that means supplying them when calling `client.Beta.Messages.NewThread(...)`, the constructor for the beta message thread feature.